An employee who wants to know their remaining time off, how it has accrued, or where a request stands can get those answers in Claude from UKG data. A manager gets a wider view that takes in the team's balances, requests and time-off schedules. Both views come from UKG Bryte, the Claude marketplace plugin for UKG HR and workforce data, and each person sees only what their UKG permissions allow.